**Troubleshooting: wrong answers when Claude reads charts**

This entry covers charts and graphs sent to the Claude API as PDFs with a text question. The three fixes come from the Claude Cookbook recipe "Working with charts, graphs, and slide decks" (March 3, 2024), whose examples run on `claude-sonnet-5-5`. Match your symptom to a cause before changing anything.

**Symptom: the final number of a calculation is sometimes wrong.**
Arithmetic is the likely cause. In the recipe's example, a question about 2016 revenue per retail unit sold requires a division, and Claude occasionally gets the final answer wrong by mishandling the calculation. A single correct run therefore does not rule the problem out. Consider providing Claude with a calculator tool so that it avoids this kind of mistake.

**Symptom: answers about a very complicated chart are unreliable.**
Have Claude lay out the data before it answers. Add this instruction to your prompt:

```
First describe every data point you see in the document
```

The gain resembles what traditional chain-of-thought prompting brings, where a model works through intermediate steps ahead of its conclusion. Here the intermediate step is an inventory of the chart's values.

**Symptom: errors appear on charts where color carries the meaning.**
Claude occasionally struggles when a chart relies on lots of colors to convey information. A grouped bar chart with many groups is the typical case. Ask Claude to begin by identifying the graph's colors using HEX codes, the hexadecimal notation for colors, and then to answer the question. This can boost accuracy.

**Quick reference**

| Problem | Fix |
|---|---|
| Arithmetic slip | Calculator tool |
| Highly complex chart | Describe every data point first |
| Many colors | Identify colors by HEX code first |